`cms_search_articles` and `cms_article_details` are the Article tools of the CMS Coverage MCP connector, as described in the Healthcare MCP Tool Reference of Anthropic's Prior Authorization Review Skill. The first searches billing and coding guidance documents related to LCDs (Local Coverage Determinations, the regional policies by Medicare Administrative Contractors). The second gets complete article details with codes, modifiers, bill types and revenue codes.